**Q: What's the call for opening a single notice from Anthropic in the beta Compliance API on the Claude platform? I don't want the whole list.**

That is Get Review Notice, which reads one review notice. The notice's ID goes in the path as `{notice_id}`:

```
GET /v1/compliance/review/notices/{notice_id}
```

Review notices are Anthropic's notices to organizations, and they are one of three resources under `/v1/compliance/review`, alongside review cases and review items. When you do want the collection, drop the ID and call List Review Notices, `GET /v1/compliance/review/notices`, which lists the notices to the organizations your API key can reach, newest first by default.